"Ask your IT team to fix the configured SSH program" is a card that Claude Desktop on Windows shows when an SSH remote session can't connect through a per-user OpenSSH client. A per-user client is one that the `sshClientPath` setting names with a path starting with `%LOCALAPPDATA%\`, which needs Claude Desktop 4.4212.0 or later. The card appears when one of the client's conditions doesn't hold, such as the rule that Claude Desktop runs without administrator rights. It also appears when `sshTransport`, the setting that chooses the SSH client, is unset, `auto`, or `builtin`. A per-user client needs `sshTransport` set to `system-openssh`.